Cached tokens get no exemption when a Claude request is restricted to US inference. Writing to the prompt cache and reading from it each cost 10 percent more, just as input and output tokens do. Long prompts aren't exempt either: when a Claude Haiku 5.5 prompt exceeds 100,000 tokens and moves to that model's higher rates, those rates are also multiplied by 1.1. This is data residency pricing, which applies to Claude 4.6 and later models when `inference_geo` specifies US-only inference.